Quick tools and the slow `run_tests` tool both receive prompt answers in Anthropic's example Python async tool loop for the Claude Messages API, but the answers differ in kind. A quick tool's answer is its final result, sent right away even if tests are still going. For `run_tests`, the loop starts the tests and replies immediately with a running result, leaving the outcome for a later message:

```json
{
  "type": "tool_result",
  "tool_use_id": "toolu_01",
  "content": "Job 12 has started and is still running.",
  "status": "running"
}
```